**When I update a Zoom meeting, I expect to get the revised meeting back as JSON. Should I parse the response?**

Not on success. The Zoom plugin's rest-api skill, in the anthropics/knowledge-work-plugins repository of Claude plugins, says a meeting is updated with `PATCH https://api.zoom.us/v2/meetings/{meetingId}` and that this call returns 204 No Content when it succeeds. For that reason the plugin's Node.js `updateMeeting` function checks the status code and does not parse a success body. It parses JSON only when the request fails, to read the error message. The function ends like this:

```javascript
// PATCH returns 204 No Content on success
return response.status === 204;
```